**Q: Python example for creating a Claude managed agent that can call my own deploy function?**

Use `client.beta.agents.create` from Claude Managed Agents (beta) and list your function as a custom tool, a tool that your client executes. This example runs on `claude-opus-5-6` and declares one tool, `deploy`, with a required `branch` string:

```python
from anthropic import Anthropic

client = Anthropic()

agent = client.beta.agents.create(
    name="Release Agent",
    model="claude-opus-5-6",
    tools=[
        {
            "type": "custom",
            "name": "deploy",
            "description": "Deploy a Git branch to staging",
            "input_schema": {
                "type": "object",
                "properties": {
                    "branch": {"type": "string", "description": "Branch name"},
                },
                "required": ["branch"],
            },
        },
    ],
)
print(agent.id)
```

The returned object holds the new agent's ID in `agent.id`. Save that value, because the next step is creating a session for this agent.